**Test plan for an async tools client**

Scope: a client for Claude Managed Agents sessions (beta, header `managed-agents-2026-04-01`) created with async tools, where the agent can work and answer messages while tool calls are open. The tests use a slow custom tool named `render_video`.

**T1. Message during an open call.** After `agent.custom_tool_use` arrives for `render_video`, send a `user.message` asking for a caption. The agent can reply with an `agent.message` before the render's result is sent. Don't assert that order, because other orders are equally correct and the client must not depend on one.

**T2. Single execution.** When nothing else is running during the render, expect `session.status_idle` with `requires_action` and the call's event ID in `event_ids`. Assert that the client ignores the event for this already started call and that the tool's execution count stays at one.

**T3. Out-of-order answers.** Open two calls and answer the second first, while the session is `running`. Both requests should succeed.

**T4. Confirmation before result.** For a custom tool call that needs confirmation, assert that the client sends `user.tool_confirmation` ahead of `user.custom_tool_result`. The opposite order gets a 400 error.

**T5. Lost stream.** Cut the connection mid-render. Separately, simulate a clean end of stream, since the server can end one with no error after several minutes without an event. In both cases the client should reconnect to the session.

**T6. Restart.** Kill the client process. Assert that storage which outlives the process holds each call's ID, written before the call started, and each result, written before it was sent.